**`MCP_TOOL_TIMEOUT` (Claude Agent SDK)**

`MCP_TOOL_TIMEOUT` is an environment variable that changes how long a running MCP (Model Context Protocol) tool call may take in the Claude Agent SDK. It is distinct from `MCP_TIMEOUT`, which controls the timeout for connecting to a server. The TypeScript SDK also offers a per-server setting: passing `timeout` to `createSdkMcpServer()` sets the tool-call limit for that one SDK MCP server.